**Worked example: creating a workspace from a pipeline with the Anthropic Terraform provider**

A team wants an automated pipeline to create a workspace in its Anthropic organization. It uses the Anthropic Terraform provider, which Anthropic maintains in the GitHub repository anthropics/terraform-provider-anthropic. The provider handles an Anthropic organization and its Claude Managed Agents resources as code, so the workspace becomes a few lines of configuration:

```hcl
resource "anthropic_workspace" "research" {
  name = "research"
}
```

Here `anthropic_workspace` is the resource type, and the `name` argument gives the workspace the name `research`. Elsewhere in the configuration, the team declares the provider with `source = "anthropics/anthropic"`.

A credential has to be set up before the Terraform commands run. Because this job runs in a pipeline and not at someone's terminal, the team follows the README's advice for pipelines and uses a workload identity federation profile with the `org:admin` scope.

An engineer then notices that the pipeline's environment still defines `ANTHROPIC_API_KEY`. The provider gives that variable and `ANTHROPIC_AUTH_TOKEN` priority over a profile, so the team makes sure both are unset.

The job finishes with two commands:

```sh
terraform init
terraform apply
```

Since the configuration points to `anthropics/anthropic`, the first command fetches and installs the provider from the Terraform Registry. The second applies the configuration that defines the `research` workspace.